**Q: Suppose one of my connected systems comes back empty while a report is running. Will report-builder estimate the missing figure so the report looks complete?**

Its instructions forbid that. The report-builder skill in Anthropic's Small Business plugin tells Claude, "Do not invent a number." When a data source returns nothing, Claude is to write "n/a" and name the source, so the owner can see where the gap came from. The skill explains the rule with a concrete risk: a plausible-looking guess in a report that the owner forwards to their bank is a serious failure. On the default HTML report page, those "n/a" sources are listed in one footer line.